**Q: An Asana subtask takes its workspace from the parent task, right? And how do I record that one task depends on another?**

Yes. According to the asana-api skill's reference in Anthropic's claude-tag-plugins repository, `POST /tasks/{task_gid}/subtasks` creates a subtask that inherits the parent's workspace. The body's `data` object carries `name` and other task fields.

Dependencies have their own Asana REST API endpoints. `POST /tasks/{task_gid}/addDependencies` takes `dependencies` in the body's `data`, and `addDependents` takes `dependents`. In both cases the values are task gids, the string identifiers that Asana uses for its objects. To undo a link, call the counterparts `removeDependencies` and `removeDependents`.